**The ongoing duty after skipping Secrets in the migration**

An operator who left Secrets out of the owner-reference update takes on manual work afterward. The situation arises when an admission policy rejects Secret edits in step 6 of the self-hosted Claude Managed Agents move to `v1beta1`, and `secrets,` is dropped from the loop's `pvc,secrets,pods,services` list. From then on, every deletion of a pre-move sandbox must be followed by a Secret cleanup, or the affected session is unable to obtain another sandbox. The Secrets to remove have names beginning with `<sandbox-name>-nonce`.